An agent does not read everything in a skill folder at once. It begins with a small amount of metadata for every skill, moves on to a skill's instructions upon activating it, and opens bundled resource files only if the work requires them. Skill authors are expected to arrange their content so that it benefits from this staged loading. In Agent Skills, the three-level sequence of metadata, instructions and resources is called progressive disclosure.